A robotics lab keeps its motor-controller firmware in Git and wants an agent to fix compiler warnings across it. The first attempt pasted source files into the message one at a time and copied the edits back by hand.

The lab runs self-hosted Claude Managed Agents on Docker Compose, and the same approach applies on Kubernetes. Code goes in by attaching the Git repository to the session, so the agent works on a clone in its sandbox. Results come out through the agent itself: the instructions tell it to upload the files or to run this command when the fixes are committed.

```bash
git push
```

For inputs that don't live in Git, such as a log captured from a test bench, the Files API can attach files to the session on these two platforms. The Files API can also download the session's outputs.